`AnthropicAWS`, currently in beta, is how the Anthropic SDK supports Claude Platform on AWS. Seven languages spell the client their own way:

| Language | Client |
| --- | --- |
| TypeScript | `AnthropicAws` |
| Go | `anthropicaws.NewClient()` |
| Java | `AwsBackend` |
| C# | `AnthropicAwsClient` |
| Ruby | `Anthropic::AWSClient` |
| PHP | `Anthropic\Aws\Client` |
| Rust | `aws::Client` |

Capitalization varies, so TypeScript's `Aws` differs from Ruby's `AWS`.